A week after attending the Agent SDK workshop, Tomás, a data analyst who codes occasionally, wants to customize the project for his sales reports. He hesitates because he assumes the follow-on material is the advanced tier and will demand another round of study first.

That assumption is wrong for the `anthropics/agent-sdk-workshop` repository. The recipes in its `extend/` directory, which show how to add your own components to the repo, introduce no new concepts. They apply the patterns already taught in the two earlier parts of the workshop: the guided demo and the breakouts, which live in `02-breakouts/`. The condition is that the recipes build on those parts, so they suit someone who has worked through them. Tomás did both, which means he can go straight to a recipe such as creating his own breakout or swapping mock JSON for a real API call.